Before starting on Enterprise Frontier Safeguards (beta) for a Claude Platform organization, check which role you hold in the Claude Console, because setup has a role prerequisite. The same role accepts the terms for the organization and, after that acceptance, gains the ability to switch off Anthropic Human Review. If your account lacks it, setup has to be done by someone who holds the Organization Admin role.